Retrying in a tight loop is how a parcel-locker startup's script reacts when Anthropic rejects its new Google Cloud Storage bucket. Every attempt returns the same 400, and nobody has read the response body.

The script is activating an External Storage, Anthropic's record of a bucket used for customer-owned storage in Enterprise Frontier Safeguards (beta) on Claude Platform. When one of Anthropic's checks fails, the Admin API answers with a 400 whose `error.details.error_code` is `storage_verification_failed`. The instructions are in `error.details.failed_checks`, where each `message` says what to do.

The team should print those messages and act on every one. If a fix involves running `terraform apply` again, they wait 10 minutes afterward. Then they resend the activate request. One exception applies: when a `message` says to create new External Storage, they activate the new record instead of the old one.